Knowing which contractors still have no W-9 on file is part of year-end 1099 preparation. For businesses on Xero, the tax-season-organizer skill in Anthropic's small-business plugin records each contact's name, the total paid and the dates of payment, and notes whether a tax ID exists. That last item stands in for W-9 status: a blank value is read as a missing W-9. The value comes from the tax number field that Xero keeps on the contact record.